A garden-planning app's system prompt had grown a paragraph of pleas: don't run commands, don't look things up online. The team wanted their planting-schedule agent simply to lack those abilities while keeping the others.

Claude Managed Agents (beta, header `anthropic-beta: managed-agents-2026-04-01`) lets them narrow the built-in agent toolset to a subset in two steps when creating the agent with `POST /v1/agents`. First, the `agent_toolset_20260401` entry gets `"enabled": true` in `default_config`, which makes "on" the default for its tools. Second, every unwanted tool is listed in `configs` with `"enabled": false`.

```json
"tools": [
  {
    "type": "agent_toolset_20260401",
    "default_config": { "enabled": true, "permission_policy": { "type": "auto" } },
    "configs": [
      { "name": "bash", "enabled": false },
      { "name": "web_fetch", "enabled": false },
      { "name": "web_search", "enabled": false }
    ]
  }
]
```

The tools left unlisted keep the default. They run under `auto`, where a call can pause for approval; the team answers `deny` on unattended runs and never sends `allow` to every paused call.